The version that was created, the newest version at the time of deletion, the version after a replacement and the version a security scan examined are all reported by one field name in the Claude Compliance API's `GET /v1/compliance/activities` feed. The activity's `type` decides which reading applies: `claude_skill_created`, `claude_skill_deleted`, `claude_skill_replaced` and `claude_skill_security_scan_completed`, in that order. The shared field is `skill_version`, a string that can be absent or null on any of the four.